**The `agents` project in Claude Quickstarts**

Claude Quickstarts, the GitHub repository anthropics/claude-quickstarts, is a collection of projects that help developers start building applications with the Claude API. One of its projects, `agents`, is a minimal educational implementation of LLM (large language model) agents. Its README sets expectations in a note at the top: "This is NOT an SDK, but a reference implementation of key concepts".

The project demonstrates how to build effective agents with the Claude API, and it links to Anthropic's engineering article on that topic at https://www.anthropic.com/engineering/building-effective-agents. Its central idea is that sophisticated AI behaviors can emerge from a simple foundation, which the README describes as LLMs using tools in a loop.

The code is small to match. The core logic runs to under 300 lines, the implementation is not prescriptive, and production features are left out on purpose. Developers are invited to translate the patterns into their own language and production stack, and the README notes that Claude Code can help with that translation.

Three components make up the project:

| Component | Responsibility |
|---|---|
| `agent.py` | Manages Claude API interactions and tool execution |
| `tools/` | Holds tool implementations, both native and MCP tools |
| `utils/` | Holds utilities for message history and MCP server connections |

A reader interested in how the agent talks to Claude and runs tools would look at `agent.py`. The tools themselves are implemented in `tools/`, and the supporting code for message history and for connecting to MCP servers sits in `utils/`.